`bootstrapOidc` in Claude Desktop on 3P describes the OpenID Connect provider for the bootstrap sign-in and has one required attribute, `clientId`. That is the OAuth client ID of the desktop app registration at the identity provider, a public client using PKCE. The provider is located either by an HTTPS `issuer` with OIDC discovery or by `authorizationUrl` together with `tokenUrl`. The `scopes` value is space-separated, and the token's audience must match what the bootstrap server validates. The values here are placeholders.

```json
{
  "bootstrapOidc": {
    "clientId": "example-client-id",
    "issuer": "https://idp.example.com",
    "scopes": "scope-one scope-two"
  }
}
```